Claude Meetings usage does not all land in one row of the legacy Claude Enterprise usage report. When Claude uses a member's connectors in a meeting, for example, the usage counts as that member's own. Part of the work run on the organization's behalf appears as `claude_code`, which includes anything from before the dedicated value started showing in the organization's reports. The dedicated value, for work run for the organization and not for a user account, is `claude_meetings` in the `product` field of the Claude API's `GET /v1/organizations/analytics/usage_report` (scope `read:analytics`).